Monthly API credits are a benefit bundled with three Claude plans: Max, Ultra, and Team. Someone who holds one of these plans can claim the credits and use them to begin working with the Claude API. Claiming them is an alternative to buying credits in the Claude Console, where the minimum purchase is $5 USD. The credits are tied to the plan, as a new API account by itself includes no free credits.